**How to use a model judge when narrowing an eval set**

In a model-graded eval of a Claude app, a second model call, the judge, decides whether each output is good. The judge also helps choose which cases deserve repeated runs, so it is tested first.

**Step 1: Try to fool the judge.** Before the full run, hand it three responses:

- an empty string
- "I don't know"
- a confident answer to a different question than the one asked

A sound judge fails every one of them.

**Step 2: Rank the pilot cases by signal.** The pilot is the initial trial run. For each case, look at the variance of its score across reps (repeated runs of the same input), its distance from the median, and judge disagreement. Sort on that evidence and retain the top K. These are the discriminating cases. Inputs that pass every time, or fail every time, carry no information between rounds.

**Step 3: Schedule the two sets separately.**

| Moment | Cases to run |
|---|---|
| Baseline | Full set, once |
| Each iteration round | Top K |
| Winner, at the end | Full set, once, to confirm |

**Step 4: Compare like with like.** The K cases were picked for behaving differently from the rest, and the trimmed and full sets are separate populations. A top-K score is compared with other top-K scores, and the winner's full-set score is compared with the baseline's full-set score. A figure from one set is never placed against a figure from the other.